Since the login server has to move to HTTPS anyway, an admin at a furniture maker wants to tidy up: rename the issuer entry and switch user IDs from usernames to email addresses. The company's design-brief agents run on self-hosted Claude Managed Agents 0.17.0, and newer releases don't start with an `http://` issuer.

Both cleanups are dangerous. The server records a resource's owner as the issuer entry's `name` together with the caller's subject, which is the ID that `subject_claim` selects. If either changes, designers can lose access to their own resources or take over a coworker's.

Keep the provider, the entry `name` and the subjects exactly as they are. Before anything else, confirm that every caller has the same subject at the HTTPS address as at the old one. If any subject differs, stop the move and follow the documentation shipped in the new release's archive.